**Q: Curious how automatic memory works in anthropics/commerce-agents. What does it read after a turn, and what if the person's memory gets wiped while extraction is still running?**

Post-turn extraction reads the user and assistant text of the last exchange, using `transcript_text` in `commerce_common/turn.py`. If the subject (the shopper or merchant operation the memory belongs to) was purged in the meantime, `extract_and_store` drops its batch instead of storing it.

How extraction runs depends on the path. The Messages API runtimes run it through `update_memory`, the SDK host calls the runtime, and the hosted path writes memory through `save_memory` only.